Addepar, when connected, gives the alts-brief skill in Anthropic's Claude for Financial Advisors plugin a view of upcoming capital activity. It returns future-dated capital calls by fund and date, together with the household's cash balances, so the brief can assess coverage against real cash rather than an estimate. This read looks forward only: capital calls that have already happened are not returned by it.